**One source of servers per MCP Inspector run**

The MCP (Model Context Protocol) Inspector does not mix ways of choosing servers. You cannot load a writable file and a read-only file together, and you cannot add a directly named server (an ad-hoc command or URL) to either kind of file. Switching clients won't change the outcome, because web, CLI, and TUI interpret the file flags alike and all refuse the pair. Those flags are `--catalog` for the writable list and `--config` for the read-only one.